A community radio station has a volunteer-built agent that loads the overnight playlist into desktop broadcast software. It was written for Claude Sonnet 4, and a new volunteer wants to revive it with the fewest possible edits.

The agent uses `computer_20250124`, the older of two beta versions of Claude's computer use tool, which lets Claude see screenshots and operate the mouse and keyboard. This version requires `anthropic-beta: computer-use-2025-01-24` on every request and is used with five models: Claude Sonnet 4.5, Claude Haiku 4.5, Claude Opus 4.1, Claude Sonnet 4, and Claude Opus 4.

Four of them (Claude Sonnet 4.5, Claude Opus 4.1, Claude Sonnet 4, and Claude Opus 4) are retired on Anthropic-operated platforms. There, the smallest edit is to switch to Claude Haiku 4.5 and keep the tool version and header. Partner-operated platforms set their own retirement schedules, so availability on them has to be checked separately.